**A firm ceiling for an agent's spending**

How can a developer fix the most that a single agent session is allowed to cost? In Claude Managed Agents, the control for this is the session budget, a hard dollar cap that applies to the session. Watch the unit when setting one: amounts are in cents, which makes "500" a cap of $5 and not $500. Setup is covered on the "Session budgets" page at platform.claude.com/docs/en/managed-agents/budgets.